**Q: Our system prompt is huge, and Claude Sonnet 5 seems to think before even easy replies. I don't want thinking gone completely. Can I just make it happen less?**

Yes, the triggering of adaptive thinking, which is on by default on Claude Sonnet 5, can be steered through the prompt. Emitting thinking blocks more often than you'd like can occur with large or complex system prompts such as yours. Add guidance that says when thinking is worthwhile:

```text
Thinking adds latency and should only be used when it will meaningfully improve answer quality, typically for problems that require multistep reasoning. When in doubt, respond directly.
```

After adding it, measure the effect on performance, as you should with any prompting change. This approach differs from passing `thinking: {type: "disabled"}`, which turns thinking off entirely.